A hobbyist is building an MCP server over a weather service to share with her sailing club, where each member has a personal API key. The tool has to ask for that key partway through a call. For this, Anthropic's mcp-builder Python guide in the anthropics/skills repository lists `ctx.elicit(prompt, input_type)`, the method that lets a tool request additional input from users. It belongs to `Context`, which FastMCP injects when the signature includes `ctx: Context`. The guide's example requests sensitive information this way:

```python
@mcp.tool()
async def interactive_tool(resource_id: str, ctx: Context) -> str:
    api_key = await ctx.elicit(
        prompt="Please provide your API key:",
        input_type="password"
    )
    return await api_call(resource_id, api_key)
```

The prompt is "Please provide your API key:" and `input_type` is `"password"`. The returned value is stored in `api_key` and used for the API call.